**Q: Surely wiping the conversation mid-ticket makes the agent lose its place and start over? That's why I've avoided `compaction_control`.**

That isn't what happened in the Claude Cookbook tutorial "Automatic context compaction" from November 24, 2025. It used SDK-based compaction on the beta `client.beta.messages.tool_runner` in the Anthropic Python SDK (0.74.1 or later), which clears the history and resumes from a summary.

For the ticket in progress, the summary recorded which steps were done, which remained and which fields were unset. TICKET-3's entry included:

```
- Priority: NOT YET SET
- Team: NOT YET ASSIGNED
- Steps completed: 1 (fetch), 2 (classify)
- Steps remaining: 3 (research KB), 4 (set priority), 5 (route), 6 (draft), 7 (mark complete)
```

Working from that state, the agent in that run finished TICKET-3 after the history was cleared and moved on to later tickets. If your model is Opus 4.6, server-side compaction is recommended over the SDK-based kind.